**My coding agent edits lots of files, but one early web search found the API spec it depends on. How do I protect that from being cleared?**

Put the tool's name in `exclude_tools`. This option belongs to `clear_tool_uses_20250919`, the tool result clearing strategy in the Claude API's context editing beta (header `context-management-2025-06-27`). It takes a list of tool names, and the tool uses and results of those tools are never cleared. In Python:

```python
context_management={
    "edits": [
        {
            "type": "clear_tool_uses_20250919",
            "exclude_tools": ["web_search"],
        }
    ]
}
```

By default no tools are excluded. Because the list holds tool names, it protects every `web_search` use and result, not just the one you care about, and those results keep taking up context.